**I've run Group Policy for years and want Claude Code managed the same way. Is there an administrative template, and where does it land in the registry?**

An example exists in the `examples/mdm` directory of the anthropics/claude-code repository. It comes as two files used together, `windows/ClaudeCode.admx` and `en-US/ClaudeCode.adml`, and they work with Group Policy or with Intune's Import ADMX. The managed settings are written to `HKLM\SOFTWARE\Policies\ClaudeCode\Settings`, a REG_SZ (string) value that holds the settings as single-line JSON. Out of the box the template encodes the minimal example `permissions.disableBypassPermissionsMode`. It is community-maintained and may be unsupported or incorrect, and you are responsible for the correctness of your own deployment configuration.